`marketing-monday`, the weekly growth briefing skill in Anthropic's Small Business plugin, limits what it takes from its first step, the `growth-pulse` skill. It carries forward the single sentence that explains the period, the biggest drop-off in the funnel, and any product carrying the whole trend. The full five-view dashboard (channel trend, funnel conversion, campaign return, product performance, and sentiment) is not brought into the merged brief.